**When is dropping down from Claude Opus 5.6 reasonable?**

*We've been summarizing litigation documents on Claude Opus 5.6. Volume is about to jump. Was Opus the right call, and when should we look elsewhere?*

Claude Opus 5.6 is Anthropic's recommended starting point for legal summarization, since these summaries have to be accurate. The trigger for considering something else is cost: when your documents are long enough or numerous enough that spending becomes a concern, try a smaller model such as Claude Haiku 5.5. A jump in volume is that kind of situation. For a sense of scale, Anthropic estimates 1,000 sublease agreements of 300,000 characters at $556.00 USD on Claude Opus 5.5, which shares Claude Opus 5.6's prices though token counts can differ, and $61.75 USD on Claude Haiku 5.5. Your own cost might differ.